**New to Cowork here. Claude suggested a connector in chat, I went to add it, and a notice appeared first. Is that expected?**

Yes. Claude Desktop v2.7032.0 (2026-09-22) added two prompts in Cowork that are shown before a connector is added: the health-data consent dialog and the Microsoft 365 work-account notice. The release added them to two entry points. One is adding a connector from a suggestion in the chat, which is what you did, and the other is adding one from the suggested-connectors card. In both places the dialog or notice comes ahead of the connector being added, so seeing it at that step is the intended behavior rather than an error.